While wiring up a sailing club's booking assistant, a volunteer developer labels its functions with single nouns: `weather`, `boats`, `members`. Reading the list a week later, she cannot tell whether `weather` means conditions right now or a forecast for Saturday.

Every user-defined tool in the Claude API has a `name`, alongside a description and a JSON Schema for its inputs, and that name should be specific. `get_current_weather` is better than `weather`: it states the action and narrows the subject. Other clear, descriptive names follow the same pattern, such as `search_database` and `send_email`. For the club, `boats` could become `list_available_boats`. A good name works together with a detailed description, which Claude relies on heavily to understand when and how to use the tool.

```json
{
  "name": "get_current_weather",
  "description": "Get current weather for a location",
  "input_schema": {
    "type": "object",
    "properties": {
      "location": {
        "type": "string",
        "description": "City and state, e.g., San Francisco, CA"
      }
    },
    "required": ["location"]
  }
}
```